**Screenshot pixel space in Claude's computer use tool**

Screenshot pixel space is the coordinate system that Claude's computer use tool works in: each click position refers to pixels of the screenshot your application sent back, not to the physical display. If the display has a different size and the numbers are used unchanged, clicks drift consistently in one direction. Multiply every coordinate by screen size divided by screenshot size before clicking. macOS Retina displays add a device pixel ratio of 2 that must also be accounted for. In this Python handler, `scale` is the factor that was used to shrink the screenshot:

```python
def execute_click(x, y):
    screen_x = x / scale
    screen_y = y / scale
    perform_click(screen_x, screen_y)
```